**Hourly cost, daily rows, or a single total**

Three reports on Claude spend differ in a single setting. For a total over the full range, set no bucket size, because the beta Usage and Cost Analytics API applies none by default. For one set of rows per day, ask for `1d` explicitly. For an hourly or per-minute view, the cost endpoint takes `1h` and `1m`, and it accepts every filter as well. The setting is `time_bucket_width`, which requires `ending_at` and succeeds the legacy Usage and Cost API's `bucket_width`, whose default was `1d`.